`Local session not found.` is the single 404 `not_found_error` message that the Claude Compliance API returns from `GET /v1/compliance/apps/sessions/local/{session_id}` and `GET /v1/compliance/apps/sessions/local/{session_id}/messages`. Local sessions run on users' machines. The message does not say which of four causes applies:

* The session is not in an organization the key can read, including one under another parent organization.
* The session never existed.
* Zero data retention is in effect for the session.
* All of its activity has aged past the retention period that applies to the organization that ran it.